# Code review: disabling Claude Code agent teams in user settings

**Change description:** "Claude keeps launching teammates when I only want subagents. My shell exports `CLAUDE_CODE_EXPERIMENTAL_AGENT_TEAMS=1`, so I added this to my user `settings.json`. I plan to restart Claude Code afterward."

```json
{
  "env": {
    "CLAUDE_CODE_EXPERIMENTAL_AGENT_TEAMS": "0"
  }
}
```

**Comment 1, diagnosis.** The cause is right. Agent teams are the experimental Claude Code feature in which a lead session coordinates independent teammate instances. With it enabled, a subagent that Claude names in the lead's session starts as a teammate. Since Claude can pick names unprompted, this occurs even when nobody described the job as team work.

**Comment 2, the shell export.** A `0` in user `settings.json` overrides the export, so the export won't defeat this change.

**Comment 3, other settings.** Please check the remaining sources. Project settings, local settings and a `--settings` payload are applied after user settings, so an `env` entry of `1` in any of them wins. Managed settings come after everything else. If the organization enables agent teams there, the administrator must be asked to change the managed value.

**Comment 4, restart.** Skip it. Claude Code applies settings-file `env` values to the live session on save and rereads this variable at each subagent spawn.

**Comment 5, verification.** Don't treat a named subagent as evidence of failure. With agent teams off, Claude may go on naming subagents, each name still works as an address for `SendMessage`, and each subagent's result reaches Claude when it finishes.